**I've taught for twenty years but I'm brand new to AI. Do I need a whole new set of principles for it?**

No. The AI Fluency for K-12 Educators course on Claude Academy starts from the point that your values already guide your teaching, and it advises connecting those same values to AI. You make the connection through two decisions. One is what you won't delegate, meaning what you will not hand over to AI. The course offers final judgment, relational feedback and high-stakes evaluation as examples. The other is what "useful" means in your practice, such as AI helping you or your students practice, explore ideas or get unstuck.